The Responsible Scaling Policy is Anthropic's voluntary framework for assessing and mitigating catastrophic risks as model capabilities advance. Anthropic's Enterprise AI Transformation Guide for Life Sciences describes it as "structurally similar to the biosafety levels that already govern lab work." The guide includes the policy among the resources that, Anthropic says, many life sciences customers have found useful.